A script at a ferry company bumps the timetable agent's model by sending only the new ID. A reviewer asks whether anything else rides along in that field.

It can. In Claude Managed Agents (beta), the agent's `model` field holds up to three settings beside the ID:

- `effort` sets the model's effort level.
- `speed` set to `"fast"` runs the model in fast mode, at premium prices.
- `inference_geo` pins where inference runs.

An update to a new model replaces the whole `model` value, so each setting that it leaves out is reset. The script should retrieve the agent, look at its current settings and resend those worth keeping. In Python, where `agent` is the retrieved agent:

```python
updated_agent = client.beta.agents.update(
    agent.id,
    version=agent.version,
    model={
        "id": "claude-opus-5-6",
        "effort": "medium",
        "inference_geo": "us",
    },
)
```

If the new model doesn't support a setting, the API returns a 400 error and leaves the agent unchanged.